A platform engineer at a logistics company routes Claude Desktop on 3P through an inference gateway. Analysts report that long requests give up while the gateway is still sending keep-alive pings, the small messages that hold a streaming connection open before any model output arrives.

The managed-configuration key for this is `inferenceStreamIdleTimeoutSec`, shown in the app as **Stream idle timeout**. It sets how many extra seconds Claude Desktop waits for model output on a streaming response that is sending only pings. The value is an integer from 300 to 1,800, and the default is 300, so the engineer could raise it to 600.

The key applies to the Gateway provider only and is available since version 1.44121.1. It can be set in an MDM profile, the local configuration file or the Admin Console, or returned from a bootstrap server.